The log output of a bike-share operator's older Java module looks inconsistent. Station maps uploaded with a lifetime come back with an expiry field, while maintenance guides uploaded without one have no such field in the response at all. The developer suspects a bug.

The cause is a header. That module still sends `files-api-2025-04-14`, the Claude Files API's beta header, and requests carrying it get a file's expiry back only when an expiry is set. The Files API is out of beta, and the recommended way to work with expiry in Java is `client.files()` with no beta header, on SDK 2.56.0 or later:

```java
FileMetadata guide = client.files().upload(
    FileUploadParams.builder()
        .file(Paths.get("/path/to/guide.pdf"))
        .build());
System.out.println(guide.expiresAt());
```

Here `expiresAt()` is an `Optional`, empty because the guide has no expiry. An expiry, where set, is not a guaranteed-deletion control.